**How do I unhook my S3 bucket from a workspace via the Admin API? Is there a detach endpoint?**

You detach by updating the workspace itself. In Enterprise Frontier Safeguards (EFS, in beta), two workspace fields can name a customer-owned Amazon S3 bucket: `inference_data_privacy.safeguards_storage` and `inference_data_privacy.transcripts_storage`. Set whichever of them names your bucket to type `internal`. One request can carry both. With the Python SDK:

```python
client = anthropic.Anthropic()

workspace = client.beta.organization.workspaces.update(
    "wrkspc_01JwQvzr7rXLA5AGx3HKfFUJ",
    inference_data_privacy={
        "safeguards_storage": {"type": "internal"},
        "transcripts_storage": {"type": "internal"},
        "human_review": {"type": "enabled"},
    },
    betas=["efs-2026-10-01"],
)
```

The `human_review` entry turns Anthropic Human Review back on. It is included because Anthropic might refuse a detach that leaves that review off. Repeat the update for each workspace that uses the bucket.